A service account, in Claude Platform OAuth (beta), is a non-human account in your Claude organization, which is your company's organization account with Anthropic. One service account has a particular role for your app: the operator service account. Your back end authenticates as the app's operator service account in order to bill a customer.